A grant writer is testing a skill that produces Word documents. In all 3 test cases, the subagent running the task wrote its own `create_docx.py` from scratch before doing anything else, and she wonders why the same work keeps being redone.

Spotting this is one of Claude's jobs under the skill-creator skill, found in Anthropic's claude-plugins-official repository. Claude reads the test-run transcripts and checks whether the subagents independently wrote similar helper scripts or took the same multi-step approach. If all 3 test cases produced a `create_docx.py` or a `build_chart.py`, skill-creator treats that as a strong signal that the skill should bundle the script.

The fix has three parts: write the script once, put it in the skill's `scripts/` directory, and tell the skill to use it. Every future invocation is then spared from reinventing the same helper.